**Coming from another OAuth provider where refresh tokens are reusable until they expire. Same for Claude's Linked billing?**

No. In Linked billing (Claude Platform OAuth, in beta), every refresh at `auth.claude.com` replaces the refresh token that you sent, so the old one is spent. How late the spent token shows up again decides the damage, and the cutoff is 30 seconds. Within 30 seconds of the replacement, the connection survives; a connection is the record that ties the customer's Claude organization to one of your user profiles. After 30 seconds, the request gets `invalid_grant` and the connection ends. All of its tokens are revoked, the customer appears as **Unlinked**, and nothing can bill them until they link again.